**Shell commands going through Git Bash on Windows**

A claude.ai or Console user on Windows may see Claude Code send shell commands through Git Bash instead of the PowerShell tool. That happens when Git Bash is installed and the session isn't fetching feature flags from Anthropic, since the PowerShell default for those accounts depends on the flags. Machines without Git Bash aren't affected and keep the tool. To use PowerShell anyway, set `CLAUDE_CODE_USE_POWERSHELL_TOOL` to `1`, as in Windows CMD:

```batch
set CLAUDE_CODE_USE_POWERSHELL_TOOL=1
claude
```